**Q: A working group lead closed my MCP SEP. I thought only Core Maintainers could shut a proposal down. Was that allowed?**

A: It was, provided the proposal falls within that working group's scope. In the Model Context Protocol community, a WG Lead (working group lead) may triage and close in-scope Specification Enhancement Proposals (SEPs), the design documents that propose protocol features or process changes.

The lead's decision is not the last word, because such a closure is subject to appeal to the Core Maintainers. If you believe the lead closed your SEP wrongly, the Core Maintainers are the group to appeal to.